# Code review: permission set policy for AWS sign-in to Claude Platform on AWS

This review covers an inline policy for Claude Desktop on 3P, the third-party inference setup of Claude Desktop. With AWS sign-in, people authenticate through IAM Identity Center and their own AWS credentials sign each request to Claude Platform on AWS, so nobody shares a key.

The submitted draft:

```json
{
  "Version": "2012-10-17",
  "Statement": [
    {
      "Effect": "Allow",
      "Action": "aws-external-anthropic:CreateInference",
      "Resource": "arn:aws:aws-external-anthropic:us-west-2:123456789012:workspace/wrkspc_01AbCdEf23GhIj"
    },
    {
      "Effect": "Allow",
      "Action": "sts:GetWebIdentityToken",
      "Resource": "*"
    }
  ]
}
```

**Comment 1.** The workspace statement should allow `aws-external-anthropic:CountTokens` as well as `aws-external-anthropic:CreateInference`.

**Comment 2.** That ARN is the sample value. Replace it with our workspace's ARN.

**Comment 3.** A statement allowing `sts:TagGetWebIdentityToken` on `*` is missing.

**Comment 4.** `sts:GetWebIdentityToken` takes two conditions. Use this statement:

```json
{
  "Effect": "Allow",
  "Action": "sts:GetWebIdentityToken",
  "Resource": "*",
  "Condition": {
    "ForAnyValue:StringEquals": {
      "sts:IdentityTokenAudience": [
        "https://api.anthropic.com",
        "https://platform.claude.com"
      ]
    },
    "StringEquals": {
      "aws:CalledViaLast": "aws-external-anthropic.amazonaws.com"
    }
  }
}
```

**Comment 5.** After creating the permission set in the IAM Identity Center console, assign it and the people who need access to the AWS account that holds the workspace.

**How to verify.** In Claude Desktop, open **Developer > Configure Third-Party Inference…**, set **Inference provider** to **Claude Platform on AWS**, and set **Credential kind** to **Interactive sign-in**. Fill in the connection fields and add at least one model under **Models**. Click **Test connection** and sign in when the browser opens. Finish with **Apply Changes** and **Save & Restart**, clicking **Sign in with AWS** if the app asks you to sign in again.